**Ran our Claude unlink script twice by accident. The first run listed an ID and the second listed nothing. Is that expected?**

Yes. The Claude Platform OAuth revocation endpoint (a Beta Service, not necessarily production-ready) replies with HTTP 200 and names the connections that this particular request ended:

```json
{
  "revoked_connection_ids": ["ocon_01HV9Z"]
}
```

By your second run the connection was already over, which is one of the cases that yield an empty array. The others are a token or ID that is unknown or belongs to a different app, and a request that ended a token without ending a connection. No field explains which case applied, so an empty array taken alone can't distinguish a repeated request from a mistyped ID.